**Decision guide: architecture and build configuration for the Zoom Meeting SDK on Windows**

A Visual Studio project for the Zoom Meeting SDK involves a few choices, and the Meeting SDK Windows reference in the partner-built Zoom plugin (part of Anthropic's knowledge-work-plugins repository) shows which settings depend on them.

**Does the environment qualify?** The reference lists Windows 10 or later, or Windows Server 2016+, as the operating system. It calls for Visual Studio 2019, 2022 or later, with C++11 or later. The project type to start from is a new C++ Console Application.

**32-bit or 64-bit?** Either works, since x86 (32-bit) and x64 (64-bit) are both supported. The choice decides which builds of jsoncpp and curl to install from vcpkg, the C++ package manager: `jsoncpp:x64-windows` and `curl:x64-windows`, or `jsoncpp:x86-windows` and `curl:x86-windows`. The Additional Include Directories under C/C++ → General are written with `$(PlatformTarget)` in place of a fixed architecture name. They are `$(SolutionDir)SDK\$(PlatformTarget)\h`, its `meeting_service_components` and `rawdata` subfolders, `C:\vcpkg\packages\jsoncpp_$(PlatformTarget)-windows\include` and `C:\vcpkg\packages\curl_$(PlatformTarget)-windows\include`.

**Debug or Release?** Two settings in the C/C++ group change with the configuration.

| Setting | Debug | Release |
|---|---|---|
| Code Generation → Runtime Library | Multi-threaded Debug DLL (/MDd) | Multi-threaded DLL (/MD) |
| `_DEBUG` preprocessor definition | Listed for this configuration | Not listed for it |

The remaining preprocessor definitions carry no configuration note in the template. Those are `WIN32`, `_CONSOLE`, `_UNICODE`, `UNICODE` and `%(PreprocessorDefinitions)`.